# Design note: what changes in a stored MCP Registry record

This note covers the data store of a marketplace that aggregates Model Context Protocol (MCP) Registry metadata and serves it as a subregistry, meaning that it also implements the registry's OpenAPI spec. The registry is in preview, so the design must tolerate breaking changes or data resets before general availability.

**Registry metadata is mostly fixed.** A server's metadata, such as its `name`, `description`, `version` and `packages`, is generally immutable.

**The `status` field moves.** It is the exception, and the registry may update it to values such as `"deprecated"` or `"deleted"`. Keeping each stored `status` up to date is the recommended practice, so the store must allow updates to this field. Incremental syncs with `updated_since` deliver deleted servers along with other changes, and the sync job applies them.

**Deleted servers leave the index.** A server typically receives `"deleted"` for violating the registry's permissive moderation policy, a sign that it might be spam, malware or illegal. Removal is the aggregator's choice, and this marketplace removes them.

**The marketplace's own data goes in `_meta`.** A subregistry can inject custom metadata into a server's `server.json` through that field, preferably under a key that reflects the subregistry. Ratings, download counts and scan results are stored in this form:

```json
"_meta": {
  "com.example.subregistry/custom": {
    "user_rating": 4.5,
    "download_count": 12345,
    "security_scan": {
      "last_scanned": "2025-10-23T12:00:00Z",
      "vulnerabilities_found": 0
    }
  }
}
```